**Q: Show me a fire-and-forget logging hook. Is `asyncTimeout` in seconds?**

It's in milliseconds. In the Claude Agent SDK, `asyncTimeout` is an optional limit for the background operation, so `30000` means 30 seconds; the matcher's separate `timeout` option is the one measured in seconds. Start the background task, then return the async output at once. The logging function in each example is one you define.

```python
async def async_hook(input_data, tool_use_id, context):
    asyncio.create_task(send_to_logging_service(input_data))
    return {"async_": True, "asyncTimeout": 30000}
```

```typescript
const asyncHook: HookCallback = async (input, toolUseID, { signal }) => {
  sendToLoggingService(input).catch(console.error);
  return { async: true, asyncTimeout: 30000 };
};
```

Python spells the flag `async_` and needs `import asyncio`. The agent proceeds without waiting, so this hook can't block, modify, or inject context into the operation.